One line item denominated in CCUs (Claude Consumption Units, $0.01 USD apiece) is how marketplace-billed Claude usage appears on a cloud bill. If that line is on an Azure bill, the charge came through the Azure Marketplace from Claude in Microsoft Foundry. On an AWS bill, the equivalent line arrives by way of AWS Marketplace and belongs to Claude Platform on AWS.